Launched in beta on October 29, 2026, Anthropic's Usage and Cost Analytics API gave Claude Console organizations and Claude Enterprise organizations two reporting endpoints, which between them covered token usage and cost:

```
/v1/organizations/analytics/usage
/v1/organizations/analytics/cost
```

Requests used the `analytics-usage-cost-2026-08-24` beta header. Results could be filtered and grouped by dimensions including model, workspace, API key, and the user or service account that was behind each request.